Spotting a security flaw and reliably exploiting it are different abilities, and Anthropic's cybersecurity solutions page says that a year before it was written, the most capable AI models had only the first. The page marks the change with browser and operating-system sandbox protections: other frontier models were still stopped by them, while one model broke through them consistently. That model was Claude Mythos Preview. From this, Anthropic argued that defenses designed around the previous year's assumptions had already fallen behind.